Ten minutes of clicking through GitHub's settings pages have not turned up the two numbers a developer at a ferry-timetable app is after. She knows her repository by owner and name, but the keyless access she is setting up for a GitHub Actions job asks for IDs.

One command prints both, the repository ID and then the owner ID:

```
gh api repos/OWNER/REPO --jq '.id, .owner.id'
```

They belong in the `claims` of a workload identity federation rule, the Admin API object that decides which jobs may act as a service account. Claim values in a rule's `match` are strings, so each ID is written in quotes:

```python
"claims": {"repository_id": "<repo-id>", "repository_owner_id": "<owner-id>",
           "ref": "refs/heads/main", "event_name": "push"}
```

She passes this through `client.beta.organization.federation.rules.create` in the Python SDK, using an `org:admin` OAuth token, and protects main because any job started by a push to it matches.